**Does the `model` field matter when all I'm doing is counting tokens?**

*I figured any valid ID would do.*

It matters: the Claude token counting endpoint uses the tokenizer belonging to the `model` in the request. That behavior also gives you a way to size a migration. Count one request twice, first with the model you run today and then with the one you plan to adopt, and compare the two `input_tokens` values. In the Python SDK:

```python
import anthropic

client = anthropic.Anthropic()

for model_id in ["claude-opus-4-6", "claude-fable-5-2"]:
    response = client.messages.count_tokens(
        model=model_id,
        messages=[{"role": "user", "content": "Hello, Claude"}],
    )
    print(model_id, response.json())
```

Substitute a real prompt from your workload, because the gap between tokenizers depends on the content.